**Platform list for the progress updates beta**

Progress updates, the notes that supported models such as Claude Opus 5.6 write between tool calls, have beta status on every platform that offers them. The beta header is `thinking-display-updates-2026-08-18`. The platforms are:

- Claude API
- Amazon Bedrock, including bedrock-runtime
- Claude Platform on AWS
- Claude Models on Google Cloud, both Anthropic managed and Google managed
- Microsoft Foundry

Requests to Amazon Bedrock's bedrock-runtime carry the beta inside the request body, in the `anthropic_beta` array.